**`thinking`, `redacted_thinking` and `connector_text` after a fallback**

`thinking`, `redacted_thinking` and `connector_text` blocks are left out of the resent assistant turn when they come before the last `fallback` block. This rule applies on the Claude API after a refusal partway through a stream with server-side fallback (beta), where a `fallback` block marks a switch between models. A `connector_text` block contains the text that some responses have between tool calls. Blocks of these types that follow the last `fallback` block are kept.